**Four misconceptions about classifying support tickets with Claude**

**"We need a huge labeled dataset first."** That requirement belongs to traditional machine learning (ML), whose processes depend on massive labeled datasets. Claude is a pre-trained model and can classify tickets effectively from just a few dozen labeled examples, which significantly lowers the time and cost of data preparation. The advantage continues after launch. Reworking an established traditional ML approach is laborious and data-intensive, whereas Claude adapts to new classes or revised class definitions without extensive relabeling.

**"In that case we can skip collecting old tickets."** Needing few labels does not mean needing no data. A sample set of historical support tickets for testing is a prerequisite for building ticket routing with Claude. So is access to the support ticketing system already in use, along with familiarity with how it works.

**"Each new customer language means another model."** Traditional ML approaches typically do call for a separate model, or an extensive translation process, for every language they support. Claude's multilingual capabilities let it classify tickets written in various languages with neither, which streamlines support for a global customer base.

**"Claude removes manual triage altogether."** The accurate claim is narrower. Outliers and ambiguous inputs are a known weakness of traditional ML systems, which frequently misclassify them or push them into a catch-all category. Claude interprets the context and nuance of a support ticket better, and this can potentially reduce how many tickets end up misrouted or unclassified and in need of manual intervention. A potential reduction is different from elimination, so plans should still allow for tickets that a person has to handle.